**I'm new to the StackQL MCP Server plugin in the Claude marketplace. I assumed it comes as a separate package for each operating system, and that I'd have to pick the Windows one myself. Is that right?**

No. According to its Claude marketplace listing, StackQL MCP Server is a multiplatform bundle, meaning one package that carries the builds for several platforms. The bundle contains three binaries: darwin, linux and windows. Choosing among them falls to the host, which selects the binary via `platform_overrides`. The windows binary is therefore already inside the same bundle as the darwin and linux binaries, and the listing assigns the selection to the host.